`previous_message_id` stays unchanged when you retry a continue request on a Claude API message thread whose threshold compaction (beta, `compact_20260112` edit) returned a `compaction` block with `null` content. The retry triggers another summary call, which might fail too, for example if the request includes `tools`. Two alternatives exist: write the summary yourself, provided no async tool call is running, or send the full conversation without `thread`, where `instructions` is accepted. When `stop_reason` is `"refusal"`, favor those alternatives, since an identical request might be refused again.